Amara, a freelance web developer, counts to ten after sending a job to the background in Claude Code before she looks at it. She picked up the habit when peeking too early once ended a job she had only just started.

That pause is unnecessary from Claude Code v2.1.246 onward. Opening a background session right after dispatching it, while its process is still starting, now waits for the process. In versions before v2.1.246, opening it at that moment could stop the session and print:

```text
Session <id> was stopped while the respawn was in flight
```

The message still has a use: it appears when Claude Code is restarting a session and another Claude Code process, such as `claude stop` in another terminal, stops it. Opening the row again in agent view or running `claude respawn <id>` restarts a session stopped unintentionally.